**Automatic caching and one-hour cache lifetimes in TypeScript**

Developers who want automatic caching through Anthropic's TypeScript SDK are looking for the feature named top-level cache control, which release 0.78.0 introduced on 2026-02-19. Those who want a cache lifetime of one hour are looking for 1-hour TTL (time to live) cache control. That option is the older of the two, and `anthropic-sdk-typescript` release 0.60.0 moved it to general availability on 2025-08-13.